The investment-proposal skill in Anthropic's GitHub repository anthropics/financial-services divides a proposal for a prospective client into six numbered parts, each with a page length:

- I. About Our Firm (1 page)
- II. Understanding Your Needs (1 page)
- III. Proposed Investment Strategy (2-3 pages)
- IV. Expected Outcomes (1-2 pages)
- V. Fee Structure (1 page)
- VI. Getting Started (1 page)

This layout is Step 2, Proposal Structure, of the skill's workflow.